Required minimum distribution status, performance vs. benchmark and drift cannot come from a custodian. The first is taken from the CRM or the advisor; the other two show "— pending [portfolio platform]" if no portfolio platform is connected. Whenever connected, the custodian gives open account alerts and scheduled transfers. When it supplies the shared figures, it adds holdings, cash, gains, large flows, distribution activity, tax-loss harvesting candidates among unrealized-loss positions, and accounts with assets under management, labeled as the custodian's accounts only so a partial total isn't mistaken for the household's. The `/pre-meeting` skill in Anthropic's Claude for Financial Advisors plugin sets this division.